# Glossary: terms on the Claude Opus 5.5 specification sheet

**Adaptive thinking.** A mode in which a Claude model decides for itself how much to think, steered by the effort parameter. Claude Opus 5.5 works this way.

**Extended thinking.** The manual mode of earlier Claude models, configured with `budget_tokens`. The name refers to that mode and is not a synonym for adaptive thinking.

**Fast mode.** An option that delivers Claude Opus 5.5 output faster in exchange for premium pricing.

**Model ID.** The string that identifies a model on a given platform. For Claude Opus 5.5 it is `claude-opus-5-5` on the Claude API, Microsoft Foundry, Claude Platform on AWS, and both the Google managed and Anthropic managed forms of Claude Models on Google Cloud. Amazon Bedrock uses `anthropic.claude-opus-5-5`, while Amazon Bedrock (bedrock-runtime) uses `global.anthropic.claude-opus-5-5`.

**MTok.** One million tokens, the unit in which Claude prices are quoted.

**Reliable knowledge cutoff.** The date through which a model's knowledge is most extensive and reliable. Claude Opus 5.5 has June 2026 here.

**Tokenizer.** The component that determines how much text a token count represents. Claude Opus 4.7 introduced the current one, on which 1M tokens corresponds to roughly 555k words or 2.5M Unicode characters. Models that predate it fit about 750k words in the same 1M tokens, so a word-count estimate made for one of them overstates what fits on the current tokenizer.

**Training data cutoff.** A value listed separately from the reliable knowledge cutoff. On Claude Opus 5.5 the two coincide, at June 2026.